The ClinicalTrials.gov MCP Server is the only tool that Anthropic's clinical-trial-protocol skill allows when Claude searches for published protocols during the skill's research step. The skill is a Claude Code skill in the healthcare plugin of the anthropics/healthcare GitHub repository, and it forbids generic web searches for this purpose. Claude calls the server's `get_trial_details` tool, which takes an `nct_id` (a trial's ClinicalTrials.gov identifier, such as "NCT04267848"), for each relevant trial to retrieve its protocol documents. Protocol PDFs are extracted when they are available through the MCP interface.